**Does the whole agent freeze during a video transcode?**

*Chatty asker:* So one of my custom tools transcodes video, and it's painfully slow. Meanwhile my Claude agent just sits there, even though it could be drafting the episode notes. Is there some way to say "got it, carry on" without having the result yet?

*Answer:* That is what async tools on the Claude API are for. A custom tool is one that your application executes. With an async tool, the application answers Claude's call immediately instead of holding its reply until the transcode is over, and Claude continues working while the tool runs. The transcode itself takes just as long; what changes is that the agent no longer stalls behind it. As with any change to the agent loop, test it on your eval.